# Troubleshooting: a Claude Messages API request fails over spend or usage

**Symptom.** Calls to `POST /v1/messages` return HTTP 402 or HTTP 429, and it is unclear whose limit was hit.

**First step.** Read `error.details.error_code` from the response body. Among the codes below, the 402 codes refer to the organization linked to the request's user profile, which is the profile that the request is attributed to. The two 429 spend codes refer to the organization's own contract or API tier.

**`linked_organization_spend_limit_reached` (402).** The linked organization has either reached a spend limit of its own choosing or lacks the credit to cover this request. You cannot tell the two apart from the response.

**`linked_organization_billing_unavailable` (402).** Anthropic is currently unable to bill the linked organization. The cause lies with that organization's own account, and the response does not name it.

**`contract_spend_limit_reached` (429).** The organization has reached the spend limit in its contract.

**`enforced_spend_limit_reached` (429).** The organization has crossed the monthly API usage threshold that belongs to its API tier.

**`ramp_limit_exceeded` (429).** This code is about growth, not about an amount spent. A ramp limit caps how fast usage can grow, and the request would exceed it. Wait for the time given in the `retry-after` header and send the request again.

**Common mix-up.** Three of these codes share status 429 while describing three separate limits: a contract, a monthly tier threshold and a growth rate. Logging only the status hides the difference, so record the error code alongside it.